On paper, a developer's plan for her news-summary service looks certain: move to a smaller Claude model and fetch articles ahead of time. She estimated the savings with the usual breakdown for a Claude API task:

**task time = calls × time to first token + output tokens ÷ output speed + everything else**

That equation is first-order. It sets the order in which to try changes and does not give the verdict on any of them. Her two ideas illustrate why: a prefetch can delay the first token, and a smaller model can finish later. Both effects show up only in measurement.

She should use the equation to rank the ideas, then time each against the current setup within one run, on the same tasks and from the same client. If the difference sits inside the noise, the honest result is "can't tell".